**Signing in place of a bearer key on Claude Platform on AWS**

Against `api.anthropic.com`, a curl request for Anthropic's compliance review notices authenticates with `Authorization: Bearer $ANTHROPIC_API_KEY`. Moving that request to Claude Platform on AWS changes the method: the bearer header is dropped and the request is signed with AWS SigV4. In curl, the signing for the beta List Review Notices endpoint (`GET /v1/compliance/review/notices`) is switched on by one option, whose value has four colon-separated parts, the third being the AWS region:

```bash
--aws-sigv4 "aws:amz:$AWS_REGION:aws-external-anthropic"
```